**Thin or generic answers from Claude Tag**

Replies from Claude Tag that seem shallow or could apply to any team usually point to one cause: Claude cannot reach the tools in which the work actually happens. One partial route is personal, since your own connectors can serve the requests you make yourself, where your organization has this available. For the channel as a whole, go to the person who manages Claude Tag there and ask them to connect the missing tools.